A conference-planning company is sketching a new venue-research product on Managed Agents. Its design document has a line copied from an older project: "declined requests retry on a second model through the client setting." The architect asks whether that line still holds.

It doesn't. The client setting is client-side fallback, SDK middleware that resends a refused request to the next model in a developer's list. The Messages API is the only API that supports it, in beta and on select models, where it handles calls to the SDK's beta Messages methods. For Managed Agents it is not available.

The architect has two options. Parts of the product that call the Messages API through the SDK on a supported model can keep the middleware. Parts built on Managed Agents handle the refused turn instead, following Anthropic's "Refusals and fallback" guidance.